**Worked example: a weekend return flight through LetsFG**

Suppose a traveller with one suitcase wants a weekend return between two cities that each have more than one airport. They have added LetsFG, a flight and hotel plugin from the Claude marketplace, and they ask Claude for flights. The request does not have to be in English, since LetsFG says it works in 15 languages.

*Routes.* LetsFG does not stop at the main airports. It includes every airport in both cities. It also tests split tickets, which means two one-way fares in place of one return, and considers them when the pair beats the return fare.

*Costs.* Imagine that the lowest fare lands at a distant airport and leaves out the suitcase. LetsFG prices the whole trip, counting bags, airport transfers and an Uber into the city. Once those are added, that fare may no longer be the lowest total. This step exists so that a cheap flight to the wrong airport does not mislead anyone.

*Reliability.* The plugin then examines the flight's history in two ways: its on-time record over its last 14 departures, and how often it is cancelled.

*Result.* Rather than a long list, the traveller receives three picks from LetsFG:
- best overall
- most convenient
- cheapest

Each pick arrives with the reason behind it, so the traveller can see why one option earned its label before deciding which to book.